**We have SDK code and hand-rolled HTTP code side by side. Is opting in to Claude API 2026-10-21 the same for both?**

I assumed it was one setting I'd flip everywhere.

**Answer:** There are two mechanisms. Code that builds its own HTTP requests, cURL scripts included, selects the version by sending this header:

```text
anthropic-version: 2026-10-21
```

Code that uses an Anthropic SDK switches by upgrading the SDK. An SDK's requests carry the API version that was current when its major version was released, so you install the major version that came with `2026-10-21`, for example 2.0.0 of the Python `anthropic` package. In your codebase, edit the header in the HTTP code and bump the dependency in the SDK code. Skip any Amazon Bedrock calls to Claude 4.6 or lower models, which keep their current version.